The Reprise plugin, which builds product tours and live sales demos, has its tools listed by name on the Claude marketplace. Those names split into two families according to their prefix. One family begins with `clone_`, and the other begins with `injection_`. Four members of the first family are:

```
clone_get
clone_list
clone_path_get
clone_session_end
```